The author of a voice assistant for cars wrote a stream reader that assumes each reply is either words to speak or an action to run. It speaks "Okay, let's check the weather for San Francisco, CA:" and then never fetches the weather.

A streamed tool-use response from the Claude Messages API can hold several content blocks, one after another. A content block is one piece of the reply, such as text or a tool call, and each is opened by its own `content_block_start` event with an `index`. Here a `text` block at index 0 precedes a `tool_use` block at index 1:

```sse
event: content_block_start
data: {"type":"content_block_start","index":0,"content_block":{"type":"text","text":""}}

event: content_block_start
data: {"type":"content_block_start","index":1,"content_block":{"type":"tool_use","id":"toolu_01T1x1fJ34qAmk2tNTrN7Up6","name":"get_weather","input":{}}}
```

The events between these two are omitted. The reader should track blocks by `index` and keep reading after the first block closes.